**Which web search settings of a Bedrock agent can I read through Terraform?**

Five of them. The Anthropic Terraform provider's `anthropic_beta_bedrock_agent` data source represents a Managed Agents agent on Amazon Bedrock, and its `tools.agent_toolset_20260401.configs.web_search` block exposes these attributes:

- `allowed_domains`, a list of strings.
- `blocked_domains`, also a list of strings.
- `enabled`, a boolean.
- `permission_policy`, the permission policy for tool execution.
- `user_location`, the approximate user location for search result localization.

All five are read-only. The last two are nested attribute blocks with their own fields, while the first three are plain values. The provider is in public beta, and breaking changes may require configuration updates.